**Sourced outside-processing line: internal and customer-facing content**

A sourced outside-processing line in the Claude for Manufacturing plugin is the awarded supplier bid that passes from the `supplier-quote-request` skill to the `quote-build` skill. It names the supplier and states the unit price at each quantity break, and `quote-build` cites it on the internal sheet. The rule attached to this handoff is that "the supplier's name and price stay internal". The customer quote carries the finished-part price only, so the customer is shown neither who performs the outside process nor what that supplier bid for it.